Every night a customer-support analytics tool submits thousands of edited transcripts, earlier thinking blocks included, to Claude Opus 5.6 in bulk. The same transcripts fail with a 400 when sent one at a time, yet the bulk items succeed, and the developer wants the bad ones flagged.

The Message Batches API treats the history-editing check differently. That check fails when the system prompt, tool list, or an earlier message changed since a thinking block was produced. With `prefix_mismatch_behavior` unset, Batches drops the failing blocks or, on some models, can let them through, instead of failing the item. An item fails as `errored` on this check only when the value is `"error"`:

```json
"thinking": {
  "type": "adaptive",
  "block_binding": {"prefix_mismatch_behavior": "error"}
}
```

The `block_binding` field needs the beta `thinking-binding-controls-2026-08-01`. With it set, mismatched transcripts show up as `errored` items.